The `data-consolidate` skill in Anthropic's Claude for Manufacturing plugin handles failed matches by classifying them. Every key that fails to match when the plant's sources are joined is placed in one of eight mismatch classes. The skill then proposes the correction for each mismatch, so the user receives a suggested fix where a bare count might otherwise appear. None of those corrections is applied until the user says yes.